**Kicking off a friendly vendor's automation returns 403**

A game studio's build agent finishes its work and then starts an automated job owned by a long-time vendor. The job is a Claude Code routine, and the agent triggers it from a `limited` cloud sandbox using the token the vendor supplied.

For Claude Managed Agents (beta, header `managed-agents-2026-04-01`), the routine's token counts as the key on that request. The token belongs to an organization other than the session's, so the trigger fails with 403. Trusting the vendor's organization does not change the outcome.

This error is among those that reach sandboxes in stages from December 14, 2026, so the trigger may succeed for a while. The studio's developer checks which organization owns each routine token used in sandbox code and moves the vendor trigger out of the sandbox.